Omar is a freelance translator whose Downloads folder holds two years of contracts, invoices, and screenshots in one heap. He once pasted the file names into a chat, got a tidy filing plan back, and never moved a single file.

Claude Desktop can do the moving. In the desktop app, with the unified Claude experience that joins chat and Claude Cowork in one conversation, he gives Claude access to a folder on his computer. Claude can then read, organize, and create files there. He asks "Organize my Downloads folder by file type and date," and he sees the result in the folder itself.

Claude reaches local files only while Claude Desktop is open, so Omar leaves the app running until the sorting is done. By default, Claude asks before permanently deleting files in a folder he has connected.